Amara, a security lead at a software company on a Team plan, has been drafting three separate lists of approved websites: one for staff who let Claude use Chrome, one for the desktop app's side-panel browser, and one for developers whose coding assistant opens web pages.

She only needs one set. On Team and Enterprise plans, the organization's site allowlist and blocklist govern the Claude in Chrome extension and also the built-in browser in Claude Desktop, and that coverage includes the browser in Claude Code. A site Amara blocks is blocked across all of them, and her allowlist applies to all of them too. As for how strict to be, Anthropic's recommended practice for organizations handling sensitive data is a restrictive allowlist.